On her own phone, a piano teacher notices that the heading of her studio's email ends mid-sentence, hiding the date of the recital. She wants a shorter line that still tells parents plainly what is inside. The improve-email-subject skill, part of the Email Marketing for GoHighLevel plugin in the Claude marketplace, handles this task. It improves email subject lines and also preview texts, with the aim that both are clear, honest and short, and do not get cut off on a phone. That last aim matches her problem exactly. According to its description, the skill is for cases when someone asks for a better subject line or for subject line ideas, so she can bring her current line and ask for a better one.